The `block_binding` request field and its beta header belong to preserved thinking on the Claude API, which checks replayed thinking blocks against the model that produced them and the conversation before them. When a harness switches Claude models mid-conversation, both should stay in place across the switch. The `messages` array should also stay the same for every model, thinking blocks included. One exception applies: a model that does not accept `role: "system"` messages gets requests with those messages left out.